Someone who wants to read the license terms that apply to individual contributions to Claude for Legal, the project that Anthropic, PBC owns and manages, will find them in version 2.2 of an Individual Contributor License Agreement. Wherever that document says "Company," it means Anthropic, PBC. The text is kept on GitHub in the repository anthropics/claude-for-legal, in the file named CLA.md.